**`Target`, `CoordinateTarget` and `RefTarget`**

`Target`, `CoordinateTarget` and `RefTarget` are the shapes that say where a member of the Claude API's browser use tool (`browser_toolset_20260801`) acts. `Target` allows either a coordinate or a referenced element; the other two allow one kind each.

| Shape | Members |
| --- | --- |
| `Target` | `left_click`, `right_click`, `middle_click`, `double_click`, `triple_click`, `hover` |
| `CoordinateTarget` | `left_click_drag`, `left_mouse_down`, `left_mouse_up`, `mouse_move`, `scroll` |
| `RefTarget` | `scroll_to`, `form_input`, `file_upload` |

`file_upload` is disabled by default. Your application runs the calls and should validate coordinates against its viewport, since the API does not.